**Our company runs Claude Models on Google Cloud (Anthropic managed). My notes say to contact sales for limits above Scale. Same process for us?**

Your route differs slightly. Contacting sales through the Rate limits page of the Claude Console (`platform.claude.com/spending/rate-limits`) is how an organization on the Claude API asks for limits higher than the Scale tier, which is the Custom tier. On Claude Models on Google Cloud (Anthropic managed), and likewise on Claude Platform on AWS, open that same page and use **Request higher limits** if you see it.

On those two platforms, the page displays **Custom tier** for every organization, whatever its real usage tier, so the label alone doesn't show that you have limits above Scale.